An agent that keeps what it learned from one session to the next is the stated result of a Code with Claude workshop, along with the knowledge participants need to build the same setup for agents of their own. The workshop's description frames the underlying problem as an agent losing all it has learned each time a session is closed. This workshop is called "Agents that remember".